**Approving messages before they leave this computer**

Claude can decide on its own to message another of your Claude Code sessions, and its targets can include sessions on your other machines or in the cloud, which are reached through Anthropic servers. If you want to approve any such cross-session message before it travels past the current machine, Claude Code has a setting for exactly that purpose: set `isolatePeerMachines`.